**Getting a morning digest out when retries run dry**

A news digest service summarizes hundreds of articles through the Claude API in a single burst at 7 a.m. Some mornings, calls keep returning HTTP 529 `overloaded_error` even after retries with exponential backoff (waits that grow after each attempt), and the digest ships with gaps.

A 529 comes from high API demand or service capacity being reached. Retrying is the first fix, and three further measures can mitigate it:

- **Use a different model.** Haiku is often less loaded, so the service can fall back to a Haiku model for summaries that keep failing.
- **Spread requests over time.** Articles can be summarized as they arrive overnight, which removes the single burst.
- **Implement request queuing.** Each article becomes a queued job, and one that gets a 529 returns to the queue for a later attempt.

The digest service can combine these measures with its existing backoff.